The Claude apps gateway is one of the ways an organization can set up Claude Code access for its developers. It is self-hosted, so the organization runs it. The gateway does two jobs: it signs developers in with the organization's identity provider (IdP), and it routes inference to whichever cloud provider the organization has configured.